A Helm chart is Anthropic's documented route for Kubernetes users of Claude Managed Agents self-hosted sandboxes (beta). It is covered in the guide titled "Run sandboxes on Kubernetes". Self-hosted sandboxes move an agent's tool execution out of Anthropic-managed cloud sandboxes and into infrastructure you control, and when that infrastructure is a Kubernetes cluster, the chart is what you use. It is also one of the three listed ways to launch one sandbox per session, alongside a spawn script and the SDK poller.